`Anthropic::FilePart` in the Anthropic Ruby SDK can wrap content that is already in memory for upload to the Claude Files API. Its first argument is the content itself, followed by `filename:` and `content_type:` keywords that describe it. The resulting object becomes the `file:` argument of `client.files.upload`.

```ruby
file = client.files.upload(
  file: Anthropic::FilePart.new(content, filename: "notes.txt", content_type: "text/plain")
)
```

The Files API is out of beta, and `client.files` works without a beta header on SDK 1.64.0 or later.